**How much room does `max_tokens` need with a 10000-token thinking budget?**

*My Claude Opus 4.6 replies are short, so I capped `max_tokens` at 1000 and gave extended thinking 10000 tokens. The Claude API refuses the request.*

The two numbers are in the wrong order. With extended thinking on Opus 4.6 and earlier models, `budget_tokens` (the thinking budget) must be smaller than `max_tokens`. Setting them equal fails too. This is a common mistake on those older models:

```
# Error: the budget is not below max_tokens
thinking: budget_tokens=10000, max_tokens=1000

# Works
thinking: budget_tokens=10000, max_tokens=16000
```

Either raise `max_tokens` past the budget, as in the second line, or shrink the budget until it sits under your cap.